# How to build a release-notes digest agent with narrow web access in Claude Managed Agents

This recipe covers an agent that visits a few known vendor sites and returns one digest of recent changes.

**1. Confirm that the job names a need for the web.** The prebuilt toolset `agent_toolset_20260401` has two web tools. `web_fetch` reads a URL, and `web_search` finds pages. A general-purpose or open-ended brief would justify neither. Here the URLs are known, so only `web_fetch` gets `enabled: true`:

```yaml
type: agent_toolset_20260401
configs:
  - {name: web_fetch, enabled: true}
  - {name: web_search, enabled: false}
```

**2. List the sites on the tool.** Because they are known in advance, add them to the `allowed_domains` of `web_fetch`.

**3. List them again on the environment if networking is `limited`.** The environment is the sandbox configuration, and under `limited` networking the same sites belong in its `allowed_hosts`. A host placed there becomes reachable from the sandbox too, so add only the ones the job needs.

**4. Start the session with an outcome.** An outcome pairs the task with a rubric, and the harness grades the work against it and iterates. It is the default kickoff for a job with one checkable deliverable, which a digest is. If the agent instead took a stream of questions about releases, a conversational kickoff would fit, without an outcome for each answer.

**5. Make each criterion gradeable by itself.** "A good report" gives a grader nothing to check. The model to follow is a criterion like "a CSV with a numeric `price` column per SKU". For the digest, that could be "one section per vendor" and "every entry states a version number and the URL it came from". Treat the first rubric as a starter and tune it.